When someone mentions "threads" on Claude Platform, check which product they are working in. If the context is Claude Managed Agents, the term refers to session threads. If the goal is to send only new messages on each Messages API request while the server briefly retains the earlier conversation, a different feature applies. That beta feature of the Messages API is called message threads, and it is not the same thing as a session thread.